A request that deletes a telemetry destination through the Claude API can carry a version string and an array of AnthropicBeta values, and neither one is required. The string, such as `2026-10-21`, travels in the `anthropic-version` header, while the array travels in the `anthropic-beta` header. Both are optional headers of the beta Delete a Telemetry Destination endpoint, `DELETE /v1/organizations/telemetry_destinations/{destination_id}`.